**Add** on claude.ai runs a check on a customer-managed encryption key (CMEK), the same check that **Verify** runs in the Claude Console and that the Admin API's validate call runs. When the check fails, claude.ai shows this message:

```text
The encryption key couldn't be added.
```

Look for the cause among the verification failures for the service that holds the key: AWS KMS, Google Cloud KMS, or Azure Key Vault.